The Ninout connector for Claude, which handles form design, publishing, and analysis in chat, has two prerequisites. The first is an account for one of the services on the Ninout platform: Ask One, CREATIVE SURVEY, or Fan Fan Fan. The second is a contract for the Ninout MCP option. Both are required, so an account alone is not enough to use the connector.